Picture a long reply from Claude shown to a person in an app. If the app waits for the complete response, that person reads nothing until the final piece has been written. If output is passed along as it arrives, reading begins with the first visible piece while the rest is still coming. The Claude API feature behind the second experience is streaming, which suits requests that a user is waiting on and shortens how long the wait feels.